`server.json` is the standardized format in which the MCP Registry, the official metadata repository for public Model Context Protocol servers (in preview), stores server metadata. It holds four kinds of information: the server's unique name, such as `io.github.user/server-name`; where to locate the server, such as an npm package name or a remote server URL; execution instructions, such as command-line args and env vars; and other discovery data, such as a description and the server's capabilities.